Wen, a finance clerk, hesitates over a chat button labelled "Send reminder". Several invoices are overdue, and she can't tell which one the click would act on, so she asks the assistant again every time.

Her assistant is based on the email-agent demo in the anthropics/claude-agent-sdk-demos repository. Under its Actions Specification (v2), the button is an action instance: a template filled in with precise parameters by the chat agent. Instances are meant to be highly specific, with full context in the `label` and `description`. The relevant fields of such an instance look like this in TypeScript:

```typescript
{
  templateId: "send_payment_reminder_acme",
  label: "Send payment reminder to ACME Corp for Invoice #2024-001",
  description: "Invoice #2024-001 ($5,000) is 15 days past due"
}
```

A click directly executes code with all parameters pre-filled, so this wording is what tells Wen the company, invoice and amount beforehand.